A team building a Rust bot for a game studio's bug tracker wants Claude to look up tickets, receive the results and keep going until it has an answer. The tracker's functions are already exposed through an MCP server, and the team searches the crate for something that runs the whole cycle and wires that server in.

The Claude API Rust SDK (the `anthropic` crate, in beta) has neither helper. It lacks a tool runner, the helper that would drive the tool-use loop, so the team writes the manual tool-use loop in its own code.

MCP helpers are missing from the Rust SDK as well. There are two replacements: use the MCP connector, or declare the MCP server's tools as the application's own tools and handle them in the manual loop.